**Picking a beta value per resource**

One program may create a session and then update a memory store in Claude Managed Agents (beta), and those two HTTP requests cannot share a beta opt-in. The session call belongs to the group of agents, environments, sessions, vaults, deployments and deployment runs. The memory store call stands apart, and sending the two beta headers together on it produces a 400 error. The header involved is `anthropic-beta`, with a different value on each request:

```
# request 1: the session
anthropic-beta: managed-agents-2026-04-01

# request 2: the memory store (this value alone)
anthropic-beta: agent-memory-2026-07-22
```